**Reading a token ledger before setting a task budget**

A task budget (beta, Messages API) is the advisory number of tokens Claude may spend over one agentic loop. The ledger below is illustrative. It records one log-analysis task on Claude Opus 5.6, run with no `task_budget` set.

| Request | `usage.output_tokens` | Tool result appended afterward |
| --- | --- | --- |
| 1 | 3,000 | 9,000 |
| 2 | 4,500 | 14,000 |
| 3 | 7,500 | none |
| Sum | 15,000 | 23,000 |

The middle column covers everything Claude generated: text, thinking and tool calls. Adding it up across all three requests gives 15,000, which is still only part of the spend. Tool results that the client inserts between requests must be added, bringing the task to 38,000 tokens.

One ledger is a single data point. Collect totals like this for a representative sample of unbudgeted tasks and take the 99th percentile as the first budget. Then observe how behavior shifts and move the number higher or lower. The budget ends up reflecting the real spread of task lengths, which a guess or fixed default does not.

Undercounting has visible costs. Thinking tokens are charged to the budget, so when adaptive thinking is on (Claude decides when and how much to think), thinking shrinks as the allowance runs down. A budget that is plainly insufficient can do more damage. Given something like 20,000 tokens for hours of agentic coding, Claude Opus 5.6 or another supported model might decline the job, cut its scope sharply, or stop early with a partial result, because it avoids starting what it cannot complete. When those symptoms follow a new budget, increase the budget first and investigate other parameters afterward.